**Q: Claude Code just asked permission to search a folder outside my project. I don't remember that folder. The prompt means it's really there, right?**

No, the prompt tells you nothing about whether the folder exists. For both the Glob tool (find files by name) and the Grep tool (search file contents), Claude Code settles the permission question first and looks for the search path afterward. A `path` outside your working directories goes through the read-permission check even when nothing exists at that location.

You can therefore be asked about a directory that isn't on disk at all. Treat the prompt as a request to read that path, and check the file system yourself if you want to know whether it is real.